**Is one error code all I need to handle?**

*List Effective Spend Limits seems to have just `organization_type_not_supported`. So that's the only way it fails?*

No. That code, sent with HTTP status 400 and found at `error.details.error_code`, is the error specific to `GET /v1/organizations/spend_limits/effective`. On top of it, the endpoint can return the Claude API's general HTTP errors, just as any other method can. A client for this beta endpoint, which is supported only for Claude Enterprise organizations and not for Claude Console organizations, should therefore check for the specific code and also handle general HTTP failures, for example through the same logic it already uses for other Claude API calls.